When the Zoom Video SDK suggests a new size or frame rate, the `VideoSource` class in the Zoom plugin's Windows example Send Raw Video updates what it has stored.

```cpp
m_width = suggest_cap.width;
m_height = suggest_cap.height;
m_fps = suggest_cap.frame;
```

Here `suggest_cap` is a `VideoSourceCapability`, and it comes with `support_cap_list`, an `IVideoSDKVector<VideoSourceCapability>*` of supported capabilities. The callback that carries both arguments for such a change is `onPropertyChange`, declared by the `IZoomVideoSDKVideoSource` interface.